An engineer at a game studio plans to attach a throwaway Google Cloud KMS key to the workspace behind the studio's dialogue-writing tool. He intends to swap in the real key next week and delete the temporary one.

That plan doesn't work on Claude Platform. A customer-managed encryption key (CMEK) is a key from your own cloud account that protects a workspace's data, and attaching one can't be undone. The key can't be removed from the workspace, and it can't be replaced with another. If the key is deleted, Anthropic can't recover the data it protects, so cleaning up the temporary key would cost the studio that data.

He should create the key he means to keep, add it under **Encryption keys** on the Claude Console's Data retention page, click **Verify**, and attach it after **Connected** appears.